**Is there a tiny worked example with a known right answer, so I can check that my Voyage AI retrieval code behaves?**

The Voyage AI quickstart in Claude Platform's embeddings guide gives you one. Its corpus is six short documents on unrelated subjects: the Mediterranean diet, photosynthesis, 20th-century electronics, rivers, an Apple conference call, and Shakespeare. Each is embedded with `voyage-4`, and so is this query:

```python
query = "When is Apple's conference call scheduled?"
```

A nearest neighbor search over those vectors returns the fifth document:

```text
Apple's conference call to discuss fourth fiscal quarter results and business updates is scheduled for Thursday, November 2, 2023 at 2:00 p.m. PT / 5:00 p.m. ET.
```

That is the most relevant of the six. The example embeds the documents with `input_type="document"` and the question with `input_type="query"`.